One logging habit decides whether a notice of human access can be tied back to a real request. Each time the Claude Messages API answers, save the response's `id` (a `msg_...` value) together with details like which application sent the call, which end user it served, and which conversation it belonged to. Later, if Anthropic personnel view that content, Access Transparency writes an `anthropic_access` event to the Compliance API Activity Feed. Look up the event's `resource_details.id` in those saved records to find the exact request. An application that never logged the ID has nothing to match against.